`/legal-clinic:status` is the command that runs the `status` skill of the legal-clinic plugin in Anthropic's anthropics/claude-for-legal repository. It takes one argument naming the audience for the case summary, and it is meant for law school clinic students who need to update a client, brief their supervising professor or prepare a court status report. The three forms are:

```
/legal-clinic:status client
```

```
/legal-clinic:status internal
```

```
/legal-clinic:status court
```